**Translate Listings for Etsy: what the plugin is**

Translate Listings for Etsy is a plugin in the Claude marketplace for Etsy sellers who want buyers abroad to read their listings. It translates three parts of a listing: the title, the description and the 13 tags. These appear side by side in German, French, Spanish and other languages, and the plugin handles one listing or many. It also translates messages from buyers. According to the plugin's marketplace listing, the seller approves what goes to the shop: "You approve what goes to your shop."

The plugin contains one connector and five skills. The connector is named Makebox, and it connects to mcp.makebox.ai. Each skill covers one task and comes with a description of when it is meant to be used. The five skills are:

- choose-languages
- review-translation
- translate-buyer-messages
- translate-listing
- translate-many-listings

The skill named translate-listing takes an Etsy listing and translates it into one or more languages. Its description says that the title, description and 13 tags are "written the way buyers in that language search." The wording of a German version is therefore meant to follow how German-speaking buyers search, and a French or Spanish version is meant to follow the searches of buyers in that language. A seller asking to translate a listing is the case that this skill is meant for.